**Q: I ran the Agent SDK Workshop demo for the first time and the agent only talked. It didn't look anything up. Did I break something?**

That is the expected behavior at stage 0. Part 1 of the Agent SDK Workshop, the guided demo, runs one agent on one task four times, in stages 0 to 3. At stage 0 all toggles are off and the agent uses only `system_prompt`, a primitive of the Claude Agent SDK for Python. It just chats, with no tools and no state. Between runs you flip one switch in `config.py` and run the demo again to watch the agent get better at the same job. The switches, in stage order, are `ENABLE_TOOLS`, `ENABLE_SUBAGENTS` and `ENABLE_MEMORY`.